Step 2 of Zoom's Device Authorization Flow is where the device displays two values from the device-code response: `verification_uri`, the address the user should go to, and `user_code`, the short code the user should enter there. The user acts on a separate device, so the device itself needs no browser. The partner-built Zoom plugin (anthropics/knowledge-work-plugins) prints them after calling `requestDeviceCode`, its function that POSTs to `/oauth/devicecode`:

```javascript
const { device_code, user_code, verification_uri, interval } = await requestDeviceCode();

console.log(`\nGo to: ${verification_uri}`);
console.log(`Enter code: ${user_code}\n`);
```